Five seconds of sleep, then try again: that is how an irrigation-advice service for farmers treats every busy response from its agent calls. The number was picked by feel, and it is applied to two failures that call for different handling.

Claude Managed Agents (beta) gives retry guidance for each of them. HTTP 429 with error type `rate_limit_error` means too many requests were sent, and the rate limit headers on the response give the retry timing, so the service should read them instead of using its own constant. HTTP 529 with error type `overloaded_error` means the service is temporarily overloaded, and the request should be retried with backoff, that is, with longer waits between successive attempts. The developer therefore splits the one sleep into two branches chosen by status code: header-driven timing for 429 and backoff for 529.